An engineering manager named Beatriz must decide whether her team keeps a data-cleaning skill. Developers complain that tasks take longer with it, while its author insists the results are better. Both may be right.

Agent Skills evals settle this with the `delta` in `benchmark.json`, the file of summary statistics for an iteration. It holds the differences between runs with the skill and baseline runs without it:

```json
"delta": {
  "pass_rate": 0.50,
  "time_seconds": 13.0,
  "tokens": 1700
}
```

The `delta` shows what the skill costs (more time, more tokens) and what it buys (a higher pass rate on its assertions, the verifiable checks on the output). A skill that adds 13 seconds but improves pass rate by 50 percentage points, as here, is probably worth it. One that doubles token usage for a 2-point improvement might not be.